**Can one helper handle the returned summary for both kinds of Claude API compaction? Mine just runs `history.append(block)`.**

An append can't serve both, because the two features put the block in opposite places. In threshold compaction, the block comes after the messages it summarizes, and the API discards those messages for you. In on-demand compaction (beta, header `compact-2026-09-04`), your app requests the summary with `"compaction": {"type": "summarize"}` and then does the cleanup itself. It deletes exactly the messages it sent for summarization and places the returned `compaction` block at the front of `messages`.

Appending in on-demand mode leaves summarized messages ahead of the block, and that request returns a 400 error, `compaction_block_misplaced`. Give the on-demand path its own code that replaces the summarized messages with the returned assistant message.